**Claude Haiku 5.5 with thinking disabled can't vary effort**

A Go service calls Claude Haiku 5.5 with thinking set to `{"type": "disabled"}` and then adds a `system` message that changes effort. The request fails with a 400 stating that effort cannot change when thinking is disabled. Omitting `Thinking` (the name in Go and C#, `thinking` elsewhere) resolves it, and so does `thinking: {"type": "adaptive"}`. Claude Opus 5 fails the same way with `disabled`, while Claude Sonnet 5.5 fails with `{"type": "between_tools"}`. The restriction is part of per-message effort, a Claude API beta.